# Loud and quiet breakage when an old self-hosted Claude Managed Agents release is upgraded

Some upgrade omissions in self-hosted Claude Managed Agents announce themselves, because something refuses to start. Others change behavior while everything appears to run. Sorting the changes this way shows which ones need a deliberate check.

## Omissions that block a start

Coming from 0.15.0 or earlier, a leftover `inference.attribution` setting or `CMA_INFERENCE__ATTRIBUTION` variable keeps the server from starting, so it must be deleted. In the newer releases, each model call to the Claude API carries the IDs of its session, agent, and environment.

Coming from 0.14.0 or earlier, the server also can't start without an encryption key. The key is a database setting named `CMA_STORE__CREDENTIALS_ENCRYPTION_KEY`.

## Omissions that are easier to miss

Setting the key is only half the job for a deployment that never had one. Its stored credentials stay unusable until an operator runs `cma-server reseal` after the upgrade.

Sessions that someone paused individually in 0.14.0 are able to run again on the new release. The way to hold one is to pause its agent before upgrading, and that action stops every session of the agent, not only the one in question.

## A change that does both

Releases after 0.14.0 leave the web tools, `web_search` and `web_fetch`, off by default. If the operator doesn't turn them on, the result depends on the agent. One that names either tool and leaves it on can't start sessions. Every other agent loses the tools without any error.